One opt-in covers two kinds of cleanup on the Claude API. Whether a developer wants old tool results removed from a long conversation or wants control over thinking blocks from earlier turns, the capability involved is context editing, which is still in beta. Each request that uses it has to include the beta header `context-management-2025-06-27`. In the Python SDK, that means passing `betas=["context-management-2025-06-27"]` to `client.beta.messages.create`.